**Claude Fable and Claude Mythos on the Google Cloud advisor list**

Claude Fable and Claude Mythos each have three versions on the advisor tool's model list for Claude Models on Google Cloud (Anthropic managed). Fable is represented by Claude Fable 5.2, Claude Fable 5.1 and Claude Fable 5, and Mythos by Claude Mythos 5.2, Claude Mythos 5.1 and Claude Mythos 5. Claude Mythos Preview is absent. The list is for the Messages API, where the advisor tool, which lets an executor model consult a higher-intelligence advisor model mid-generation, has beta status.